Declaring that a tool accepts two integers, `a` and `b`, is done with nested maps when the tool is meant for a manual Claude tool loop in Go. Tagged structs are not part of this definition. Label the tool with `Name: "add"`, a plain string, and explain it with `Description: anthropic.String("Add two integers")`. The arguments are then written inside the same `anthropic.ToolParam` like this:

```go
InputSchema: anthropic.ToolInputSchemaParam{
    Properties: map[string]any{
        "a": map[string]any{"type": "integer"},
        "b": map[string]any{"type": "integer"},
    },
},
```

The Go SDK type that holds the map is `anthropic.ToolInputSchemaParam`.